**Bundling model access into a game engine subscription**

Studios that license a small game engine get an extra with their plan: an endpoint that accepts whatever text they send, forwards it to Claude, and hands back the reply. The engine vendor writes none of that text and edits none of the results. Its developers think of the endpoint as plumbing and are unsure whether it needs a classification as an offering.

It fits a typical example on Claude Platform, the model gateway or resold API access. Claude Platform classifies offerings as promptable or non-promptable by what end customers can do, and here the end customers are the studios. They send their own prompts, and what they get back is Claude's responses, passed through. A gateway or resale of that kind is a promptable offering, so the vendor classifies the endpoint as promptable.